A chess-commentary generator serves several tournament organizers, each paying for Claude usage through its own Claude organization. The developer is adding a streaming process dedicated to one federation's event and wants that process unable to charge any other organizer.

Linked billing, in beta as part of Claude Platform OAuth, offers two credentials that can charge a customer:

| Credential | Who it can bill |
| --- | --- |
| The app's operator service account | The app's linked customers |
| A customer's own OAuth access token | That one customer |

The operator service account is a non-human account in the developer's Claude organization, and no other account can bill linked customers. A customer's OAuth access token counts as that account, with a narrower reach: a request sent with it can bill the token's customer and nobody else. The federation's process should therefore send its Claude API requests with the federation's token.